A board-game publisher already has a small agent on Claude Haiku 5.5 that extracts rules from scanned rulebooks. Its developer wants a new lead agent on `claude-opus-5-6` to call on it, and she worries that attaching it will turn it into an Opus agent with an Opus-sized bill.

In Claude Managed Agents (beta), that does not happen. The lead, called the coordinator, has a roster: the list of agents it may delegate to. An entry in that roster is only a reference. The rulebook agent keeps running on its own `model`, `system` and `tools`, and its tokens are billed at its own model's rates, here those of Claude Haiku 5.5. In the Python SDK, where `worker` is the existing rulebook agent, the lead's `client.beta.agents.create` call includes:

```python
multiagent={"type": "multiagent_20261001",
            "subagents": {"type": "enabled", "predefined_agents": [worker.id, {"type": "self"}]},
            "workflows": {"type": "enabled"}},
```